**Can Haiku call a tunneled server through the Messages API, or is that Opus only?**
*The example I copied uses `claude-opus-5-6`, so I wondered.*

It isn't limited to Opus. On the Claude API, the Messages API supports MCP tunnels on Claude Platform for all models, and the supported list includes `claude-haiku-5-5` and `claude-sonnet-5-5` alongside `claude-opus-5-6`. An MCP tunnel links a workspace to your private Model Context Protocol (MCP) servers. The support is at research preview status, so it comes as-is with no uptime, support, or continuity commitment, and Anthropic may modify or discontinue it at any time. Messages API requests that use a tunnel also need one beta header: `mcp-client-2026-11-21`, `mcp-client-2026-09-15`, or `mcp-client-2025-11-20`.